# Fixing reported bugs with Claude Tag

A bug posted in an engineering channel tends to wait. Someone has to put planned work aside, reproduce the failure and trace it to its cause, and until an engineer has that time the report stays open. The investigation usually accounts for most of the effort, while the code change at the end of it is small.

Claude Tag, which is Claude added to a team channel as @Claude, can take on that investigation. Two conditions must be in place: Claude Tag is in the channel, and the repository is connected. A team member then replies to the bug report, and Claude reproduces the bug, finds the cause and opens a draft pull request.

The work is visible from the start. Claude's first reply in the thread is a checklist, which it updates as it goes, so a teammate who checks in can see how far the fix has come. When Claude finishes, it posts a message in the same thread.

The team's existing controls stay in force. Claude Tag works on its own copy of the code and opens the pull request under its own GitHub account. Branch protection and review rules therefore apply to that pull request, and the decision to merge belongs to an engineer.

That decision calls for two checks. Before anyone merges, a person should read the changed code in the pull request, and should confirm that the new test covers the case that was reported.